**The identity that provisioned our tunnel can obviously use it too. Why would my app need a different scope?**

Managing an MCP tunnel and sending requests through it are separate permissions on Claude Platform. The `workspace:manage_tunnels` scope, which programmatic tunnel setup requires, gives no access to the Messages API. When your app authenticates with Workload Identity Federation (short-lived API tokens minted from your identity provider) and asks Claude to call a private MCP server through the tunnel, its token must carry either `workspace:inference` or `workspace:developer`. The workspace matters as well: the token has to be for the workspace where the tunnel was created. MCP tunnels are in research preview.